**Q: How do I pin Claude Desktop to our corporate proxy instead of whatever the OS has? And if I set both a proxy URL and a PAC file, which applies?**

Use the two keys that Claude Desktop v1.44121.1 (2026-09-02) added for third-party (3P) deployments. `egressProxyUrl` routes the app's and the agent's traffic through a corporate HTTP proxy. `egressProxyPacUrl` points to a PAC file, which chooses the proxy per request. Either key replaces following the operating system's proxy settings, and on macOS and Windows, Cowork's workspace follows the pinned proxy too.

When both are set, the PAC file wins. Placement matters as well: the app reads both keys only from device management or the local configuration file.